A computational biologist, Dr. Okafor, has Anthropic's terminal coding tool working on a sequencing pipeline. One shell command uses a variable holding an enormous list of sample identifiers. The command looks short on screen, yet it is turned down, and she cannot see what is wrong with it.

What matters is the length after the shell variable is expanded, meaning replaced by its value. Claude Code 2.1.327 changed Bash commands whose variables expand to very long text so that they are denied. The denial comes with a message that says to use shorter values or a file.

That message gives Dr. Okafor two ways forward in Claude Code. She can cut the variable down to a shorter value, for example by handling fewer identifiers per command, or she can put the identifiers in a file and have the command use the file in place of the long variable.